**Support tickets in our Claude-powered helpdesk get a follow-up every half hour or so. Which cache duration fits that rhythm?**

A 30-minute rhythm sits in the range that the 1-hour prompt cache TTL is meant for: start-to-start gaps of 5-60 minutes between requests sharing a prefix. A user answering after 20 minutes or an agentic side-task between reads are similar cases. This is the only window in which the 2x write price pays off.

```json
"cache_control": {"type": "ephemeral", "ttl": "1h"}
```

Check your model first. On Claude Fable 5.2, Claude Fable 5.1, Claude Mythos 5.2 and Claude Mythos 5.1, staying on the 5-minute TTL and sending a `max_tokens: 0` keep-alive while idle is usually cheaper even here, unless pauses regularly approach an hour.